**Kicking off a new project from a script**

Every time a client signs, Aisha, who coordinates delivery at a consultancy, sets up a new Linear project by hand with a lead, a crew and dates. She would like to automate it, and also to pull the projects that a given person leads.

Both jobs are covered by the Linear GraphQL API as described in the linear-api skill reference of Anthropic's claude-tag-plugins repository. Listing uses `projects(filter, first)`, and its filter type, `ProjectFilter`, supports `status`, `health`, `lead`, `members`, `accessibleTeams` and date fields. Filtering on `lead` answers her second question.

Creation takes one input object:

```graphql
projectCreate(input: {name, teamIds, description, statusId, leadId, memberIds, startDate, targetDate})
```

When a deadline slips or the lead changes, she calls `projectUpdate(id, input)`. Mutations want UUIDs, so Aisha fetches the team and user IDs first, and she checks `success` in each response.